**Writing a raw HTTP client without the SDK. Full list of thread routes for Managed Agents, with verbs?**

Claude Managed Agents (beta) has five thread operations, all under a session's `threads` path. A thread is one agent's context-isolated event stream within the session.

```
GET  /v1/sessions/{sid}/threads                 list threads
GET  /v1/sessions/{sid}/threads/{tid}           retrieve one
POST /v1/sessions/{sid}/threads/{tid}/archive   archive
GET  /v1/sessions/{sid}/threads/{tid}/events    list a thread's events
GET  /v1/sessions/{sid}/threads/{tid}/stream    stream a thread's events
```

Four of them are reads with `GET`, and archive is the single `POST`. The beta header is `managed-agents-2026-04-01`, the one the SDK sets automatically on its agent and session calls. Multiagent needs no additional header beyond it.